An insurance-quote comparison site has an engineer sketching a design in which one expensive Claude model acts as a manager and hands chores to cheaper models. She assumes that this always lowers the bill.

On Claude Platform the pattern is called the orchestrator strategy: a frontier model plans, dispatches bulk work to lower-cost worker models, and synthesizes the results. Anthropic's measurements found it ahead in only two situations. One was routine work with a long cost tail, where a minority of tasks run up large costs, measured on an easy slice of the BrowseComp benchmark with earlier models. The other was work larger than one context window, measured on an internal defect-search benchmark.

She should check whether her quote jobs fit either description. If they fit neither, she should tune a single model first by sweeping its effort levels, and build the pairing only if it beats that model's whole curve of score against spend.